Security and privacy best practices for connecting data sources to Claude, together with guidance on getting started, are covered in Anthropic's Help Center. Builders have a separate route: if they make a product that would be useful in Claude, Anthropic asks them to submit it for listing. Anthropic mentioned both on April 23, 2026, and the place for those submissions is the Claude connectors directory.